# Worked example: taking apart a benchmark rule

New AI models appear often, and their public scores say little about one scientist's own work. For that reason the Claude Academy course AI Fluency for Scientists (beta) has each learner build a personal benchmark, a repeatable test made of tasks they care about. With it, a scientist can tell in minutes whether a new model is better at those tasks.

Consider a bench scientist who checks every plate and whose benchmark has an item for that task. The course's sample rule fits the case:

> When this item passes three runs in a row, I will stop checking every plate and check one in five.

It follows the template "when this item passes this reliably, I will make this change and keep this check":

| Part | In this rule |
|---|---|
| Reliability threshold | Three passing runs in a row |
| Change | Stop checking every plate |
| Check kept | One plate in five |

Before adopting the rule, the scientist pushes back on it, since it is the one that matters most to them. What would go wrong if the checking were relaxed too early? The answer sets the threshold: the costlier a mistake, the more consecutive passes the rule should require. One category is not negotiable at any threshold. A check that protects patients, or one that a regulator requires, is kept.

Once the wording is settled, the scientist stores it by telling Claude in the same chat, "Add the final rule to my benchmark skill." The benchmark is run again at the next model's release.